Mei builds a customer chat widget and found an edge case in how the Anthropic SDK for Python assembles a reply that arrives piece by piece. Her fix is ready, and she is deciding where its test should live. Her first instinct is a brand-new file named after the bug.

According to the CLAUDE.md guide in `anthropics/anthropic-sdk-python`, that is the wrong place. Streaming cases go in the fixture-based tests under `tests/lib/streaming/`, which replay recorded responses from `fixtures/`. The guide says of these cases: "Don't start a new test file for them."

Since the replay setup already exists there, Mei adds her case to those tests. The guide also wants a behaviour change to come with a test that fails before the change and passes after it, so she confirms that too.